Hive weights for a beekeeping app sit in the developer's database, and the agent asks for several hives in one session. He has been pasting each answer into a chat message such as "Hive 4: 38 kg" and hoping the agent matches it to the right request.

Claude Managed Agents (beta) has a dedicated reply event, `user.custom_tool_result`. It is tied to its call by placing the ID of the `agent.custom_tool_use` event in `custom_tool_use_id` (Java: `customToolUseId`; PHP: `customToolUseID`; C#, Go: `CustomToolUseID`). The call event carries the tool's name and input, and the output goes in `content` as content blocks. For an allowed call in Python, with `call_tool` as your own function:

```python
client.beta.sessions.events.send(
    session.id,
    events=[
        {
            "type": "user.custom_tool_result",
            "custom_tool_use_id": event.id,
            "content": [
                {"type": "text", "text": call_tool(event.name, event.input)}
            ],
        },
    ],
)
```